**Q: I've heard the Claude assistant that tells employees whether a trade is pre-cleared can also handle questions about the compliance manual. Have I got that right?**

You have. Anthropic's guide "The AI investment firm" describes an assistant that employees ask "Can I trade this?". The firm's pre-clearance system makes that decision, and Claude relays the outcome and logs the exchange. The guide adds that the same assistant can also answer questions about the firm's compliance manual, and that it cites its sources when it does. One assistant can therefore cover both tasks, passing along pre-clearance decisions and answering policy questions from the manual.